The team behind a logistics route planner gave Claude Sonnet 4.6 a reasoning allowance of 10,000 tokens. While moving their Messages API code to Claude Sonnet 5.6, they start drafting a lookup table that converts token counts into the new setting.

No such conversion exists. On Claude Sonnet 5.6, a thinking budget (`budget_tokens`) returns a 400 error. Its replacement is adaptive thinking, where the model decides when and how much to think, combined with an effort level set in `output_config.effort`. A given budget doesn't map to a particular level.

The team has to choose by testing. They send `thinking: {"type": "adaptive"}`, begin at `medium` effort, and compare two or three levels in total on their own routing questions. For example, they could run `medium`, `high` and `low`, then keep whichever suits the planner.